**Two of our services send different model strings to the Claude API. How can I check whether they count against the same organization limits?**

Ask the Rate Limits API about each string. Call `/v1/organizations/rate_limits` with the `model` query parameter, which takes a model ID or an alias, and the response holds only the entry containing that model. An entry represents one rate limit group: a set of models sharing one set of limits. If your second string appears in that entry's `models` list, both services draw on the same limits.

```python
import anthropic

client = anthropic.Anthropic()

for entry in client.organization.rate_limits.list(model="claude-opus-4-7"):
    print(entry.models)
```

The call needs Admin API credentials. This lookup exists on the organization endpoint only, since the workspace rate limits endpoint doesn't accept `model`.